An engineer adapting a research workflow has seen helper agents return vague, inconsistent notes because they were briefed poorly. The asset-comps skill in the anthropics/life-sciences repository spells out the briefing for subagents in its Research phase. Claude is told to give each one the content of `references/00-research-standards.md`, the actual list of competitors (not placeholders), the profile of the subject asset (the drug being compared), and the sources to use. One subagent is assigned the subject asset itself.

The output format is fixed as well. Subagents write their findings to markdown files in `<workdir>/waypoints/`, with names such as `research-level1-[target].md`. Each file ends with a section under this heading, holding the subagent's `anomaly_flags`:

```markdown
## Anomalies
```

Subagents also list any PDFs worth downloading.